**How `search_result_index` is numbered**

*Does `search_result_index` restart for each tool result? Claude Messages API, mixing pre-fetched and tool-returned results.*

It doesn't restart. This field on a `search_result_location` citation tells you which search result was cited, and it is one 0-based count over every `search_result` block in the request, in order of appearance across all messages and tool results. Where a block came from has no effect on the numbering.

Suppose the first user message carries a pre-fetched "Product Overview" result, and a knowledge base tool later returns "Pricing Plans". Citations of the overview have `search_result_index: 0`, and citations of the pricing result have `search_result_index: 1`. To map citations back, list the request's `search_result` blocks in order and look them up by that index.